Editing one item of a product counsel profile in Anthropic's Product Counsel plugin runs through six steps. Claude is told to read the configuration first and then display the profile in groups, each summarized in one line. Next comes the question of what to adjust, followed by the edit itself, with shared company details going to `company-profile.md`. The closing message is "Done. Your next output will reflect the change. Anything else? You can run `/product-legal:customize` anytime." That command, in the anthropics/claude-for-legal repository, is the skill that defines the sequence.